A `503` that doesn't clear on a Claude Tag API request that adds or updates something in a Bundle can come from where the organization keeps its data. An organization that stores data outside the US receives `503` every time it adds a repository or plugin, and also when it adds or updates a credential or domain entry. Stop retrying and ask the Anthropic account team whether this applies. The Claude Tag API is in beta and available to Claude Enterprise organizations only.